# Questions about Claude Code marketplaces that need no hosted marketplace repository

**Which source types can a marketplace entry use?**
In Claude Code, the `extraKnownMarketplaces` setting maps a plugin marketplace's name to an entry with a `source` object. That object has one of six types. Three of them are remote: `github` takes `repo`, `git` takes `url`, and `url` takes a `url` leading straight to a `marketplace.json` file. Two are local: `file` and `directory`, both with `path`. The sixth, `settings`, is inline and takes `name` and `plugins`.

**How do `file` and `directory` differ?**
With `file`, the `path` is the local path of a `marketplace.json` file. With `directory`, the `path` is a local filesystem path.

**When is `directory` the right choice?**
Two situations call for it: developing a marketplace, and using one that your organization deploys to each machine.

**Can the marketplace be written straight into `settings.json`?**
Yes, with the `settings` type. This declares a marketplace called `team-tools` that contains one plugin hosted on GitHub:

```json
{
  "extraKnownMarketplaces": {
    "team-tools": {
      "source": {
        "source": "settings",
        "name": "team-tools",
        "plugins": [
          {
            "name": "code-formatter",
            "source": {
              "source": "github",
              "repo": "acme-corp/code-formatter"
            }
          }
        ]
      }
    }
  }
}
```

**Why does `source` appear so many times in that JSON?**
The marketplace entry has a `source` object whose inner `source` string is `settings`. The plugin then has a `source` object of its own, whose inner `source` string is `github`. Only the marketplace listing is inline; the plugin itself has to come from an external source such as GitHub or npm, and it still needs an entry in `enabledPlugins`.